**Q: A spend limit increase request shows `"resolution": {"type": "decision"}`. That means someone approved it with an API call, right?**

Not necessarily. On a spend limit increase request in the Claude API's beta organization endpoints, `resolution` describes how the request was resolved, and `type: "decision"` covers every route other than automatic approval. That includes an approve or deny call to the API, an admin's action in claude.ai, and an action by Anthropic.

A `decision` therefore tells you neither the channel nor the outcome. Read `status` to see whether the request is `"approved"` or `"denied"`, and `resolved_by` to see who approved or denied it. While the request is still pending, `resolution` is `null`. Automatically approved requests use a separate resolution variant.